**Anthropic Java SDK 0.6.0: Bedrock, Vertex and disabling tool calls**

Version 0.6.0 of the Anthropic Java SDK, released on 2025-03-05, added client support for Amazon Bedrock and for Vertex. On the API side, the release added support for disabling tool calls. Later versions extended both platforms: 2.2.0 (2025-07-18) supported the Vertex global region endpoint, and 2.7.0 (2025-09-10) supported Bedrock authorization using API keys.